**Why is my session rejected over a model it never uses?**

*My main agent's model supports async tools, yet creating the Claude Managed Agents session returns `does not support async tools`. Surely only the main agent's model counts?*

The check is wider than that. When you create a session with `async_tools` in the Managed Agents beta, the API examines the agent's model as it stands after any configuration overrides, so an override that swaps the model changes what gets checked. It then examines the model of every predefined agent that your agent lists. A listed agent counts even if the session would never start it.

The advisor's model is left out of the check, so it isn't your culprit. The 400 error, code `async_tools_unsupported`, names the offending model. Compare that name with your overrides and your listed predefined agents.